Reusing a Claude Sonnet 5.5 request that has thinking off against a different model on the Claude API leads to a 400 response reading, for example, `"thinking.type.between_tools" is not supported for this model.` The cause is that no model other than Claude Sonnet 5.5 accepts that value. Replace `"between_tools"` in the `thinking` parameter with a thinking type supported by the model you are now calling.